Most of ABC Legal's Claude Managed Agents start with a human in the loop. The agent looks at a job or ticket and makes a recommendation, which is either stored in the job and shown in a banner to accept or reject, or posted to a Slack channel for thread replies. The responses build a labeled dataset that feeds the harvester-tuner loop (agents that gather feedback and propose prompt or config changes) and lets the team write evals and benchmark agents across frontier models. An agent enters automation mode once it proves as good as or better than humans on that specific task, and measurement continues afterward.